**Q: I remember that auto-installing plugin marketplaces in Claude Desktop had to be pinned to a commit SHA. Still true?**

Not for every marketplace. Two releases loosened that rule for `allowedPluginMarketplaces`, the managed configuration key that lists permitted plugin marketplaces.

In Claude Desktop v18.57950.1 (2026-12-08), a marketplace in a private repository that has a credential and installs automatically no longer needed a commit SHA, and it followed the newest version.

Then v19.9903.0 (2026-12-10) extended this to automatic entries on your own server and to automatic entries for four of Anthropic's marketplaces. These also installed without a commit SHA and followed the newest version.

Review your automatic entries, because one of these kinds can install even with no SHA given. To keep one from installing, set its `installationPreference` to `available`.